# Fast Mode and Batch Mode in Zoom Scribe Compared

Zoom Scribe offers two main ways to transcribe recorded media. The preflight runbook in the partner-built Zoom plugin for Claude separates them by workload, by the inputs to confirm and by the probe that shows each one works.

| | Fast mode | Batch mode |
|---|---|---|
| Suited to | One short file, immediate JSON response | Many files, long recordings, archive-style processing |
| Input check | File URL or upload path resolves | Input/output URIs are valid |
| Quick probe | `POST /aiservices/scribe/transcribe` succeeds with a known small file | Submit returns `201` with `job_id` |

For fast mode, the current limits taken from the API spec are `100 MB` per file and `2 hours` of duration. The runbook also records hosted timings from its deployed sample: ~26s for a ~17.2 MB MP4, ~26-37s for a ~38.6 MB MP4, and ~32-34s on the backend for a ~59.2 MB MP4. Some of the ~59.2 MB requests still appeared as `504` at the frontend even though the backend later completed with `200`. These are observations from one deployment and not hard API guarantees.

Storage and notifications add further checks. S3 mode needs AWS or pre-signed access set correctly, and a webhook URL must be public HTTPS if notifications are expected. Batch jobs that queue and never complete point to storage auth, URI or webhook issues. The remaining probes are that JWT generation works locally and that webhook signature verification works with the configured secret.

The runbook also asks for a post-processing contract, meaning a decision on what downstream code expects: `text_display`, segments or word-level timings. Whether channel separation or diarization (attributing speech to speakers) is required should be decided before shipping.